**Q: My understanding is that Anthropic's earnings-analysis skill wants an earnings note out within a day or two of the company reporting. Have I got that right?**

That's correct. The best-practices guide in the earnings-analysis skill, part of the earnings-reviewer agent plugin in the GitHub repository anthropics/financial-services, puts "Speed matters" first among its tips. An earnings update, the report written on a company's quarterly results, should be published 24-48 hours after earnings, not days later. The guide returns to timing in its list of common mistakes, where "Too slow" is described as publishing 5 or more days after earnings, at which point the report loses relevance.